**Q: My understanding is that once the API key exception is enabled in Claude Console, a Console Admin API key can send every sensitive Admin API request. Correct?**

Not quite. **Allow API keys to perform sensitive actions** opens sensitive actions (requests that change access, weaken protections, or move data) to API keys, but some remain out of reach for a Console Admin API key. The reason is that this kind of key doesn't belong to a user or service account. It still can't:

- Set a workspace's External Storage or human review
- Add, change, or delete an OpenTelemetry destination, or change which workspaces it covers
- Send the `data_controls` requests

Use an access token for those. A tool that takes only API keys needs a personal key or service account key scoped to the organization.